For models of strong triggering and progressive disclosure in Claude Code plugin skills, Anthropic's plugin-dev skill-development skill recommends studying three sibling skills. Working parsing scripts, references to real implementations (multi-agent-swarm, ralph-loop) and the triggers "plugin settings", ".local.md files" and "YAML frontmatter" distinguish plugin-settings. A 1,438-word SKILL.md, triggers like "create an agent" and "agent frontmatter", complete agent examples and references containing Claude Code's AI generation prompt belong to agent-development. Triggers like "create a hook" and "add a PreToolUse hook", a 1,651-word SKILL.md, plus 3 references/ files, 3 examples/ of working hooks and 3 scripts/ utilities describe hook-development.